**An organization that doesn't turn up**

Bookkeeper Oksana is tidying a client's list of charitable recipients. She asked Claude about one group by the name on its letterhead and got no match, and two overseas charities on the list didn't appear either.

She is using the Candid connector, in beta for paid Claude plans, and its coverage helps explain the overseas gap. Candid is most comprehensive for US organizations, particularly IRS-registered 501(c)(3) organizations and US grantmaking foundations.

For a specific organization that can't be found, three approaches can help:

- Search by EIN, the organization's employer identification number.
- Try alternate names or acronyms.
- Broaden the search terms.

Oksana has the EIN on a donation receipt, so she starts there for the US group.